The job-post-builder skill's question writing tips, in Anthropic's small-business plugin, warn against two habits in interview questions. The first is the leading question, one that signals the desired answer; the example given is "We value collaboration — how collaborative are you?" The second is bundling two questions into one. Interviewers are advised to ask one question at a time.